**Q: Re-running `./agents/setup.sh` in the road trip planner quickstart: will it pick up a new vendor key?**

No. In this Claude Managed Agents quickstart, the script runs `ant apply` for four resources (planner, reviewer, environment and vault) and creates the two credentials only once. Later runs apply edits from those four resources' files but leave live credentials untouched, so a change you made to a credential's `injection_location` survives.

To rotate a vendor key you have two options. Update the credential's `secret_value` with `ant beta:vaults:credentials update`, or run `./agents/teardown.sh` and set up again. Teardown archives the sessions and everything recorded in `claude-lock.json`, then removes that file.